Tomás organizes outdoor markets and wants Claude to tell him the upcoming weather for a pair of coordinates. His first attempt called the National Weather Service (NWS) points address and found no forecast text in the reply, only a link.

The `get_forecast` tool in the Model Context Protocol (MCP) Python weather server tutorial (Python MCP SDK 2.4.0 or higher) makes two requests. It reads the forecast URL from `properties.forecast` of the points response, then fetches that URL with its `make_nws_request` helper:

```python
forecast_url = (points_data or {}).get("properties", {}).get("forecast")
if not forecast_url:
    raise ToolError("Unable to fetch forecast data for this location.")

forecast_data = await make_nws_request(forecast_url)
if not forecast_data:
    raise ToolError("Unable to fetch detailed forecast.")

periods = forecast_data["properties"]["periods"][:5]
if not periods:
    raise ToolError("No forecast periods available.")
```

Only the next 5 periods are kept. A missing URL, missing forecast data or missing periods each raise a `ToolError`, which reaches the client as a result marked as an error.